Before it erases a project's local state, Claude Code shows everything it plans to delete and waits at a single `[y/N]` question, which warns that the deletion can't be undone. Only `y` lets the deletion proceed. A path that matches no stored state produces an error and exit status 1, and giving no path at all opens an interactive list of projects to pick from. This is how `claude purge` behaves, for instance when run with your own path in place of this placeholder:

```bash
claude purge ~/work/my-repo
```